**When `"success"` doesn't mean Claude answered**

A rate limit or a failed sign-in can end a non-interactive Claude Code run while the JSON response still shows `"success"` in its `subtype` field. A script that goes straight to `result` could then mistake an error for Claude's reply. The signal to rely on in `claude -p --output-format json` output is `is_error`, which is set to `true` when an API error ended the run. Read that field first and use `result` afterwards.

```bash
claude -p "Summarize this project" --output-format json | jq '.is_error, .result'
```